**Menus and popovers in MCP Apps**

Menus and popovers, meaning dropdowns, context menus, and popover panels, are patterns to avoid in MCP Apps, the interactive interfaces that appear within Claude conversations. They can get clipped by container boundaries or create z-index conflicts with the host UI. Visible controls are preferred instead: segmented buttons, toggles, or inline options.